**Quick one from someone who has run plenty of job queues: once my worker finishes a Managed Agents session, does the transcript go away by itself?**

It stays. In Claude Managed Agents (beta), a session is a stateful resource, and its transcript persists until you delete it. A self-hosted worker, the process on your infrastructure that claims a session and runs its tool calls, can finish a work item and return while the session's transcript remains in place.

If you want a transcript gone, deletion is a step you take yourself. This persistence is stated alongside the zero data retention (ZDR) status of Managed Agents, which is not eligible except for self-hosted Managed Agents under Legacy ZDR.